`CHAIN-BREAK` has two kinds of trigger. It is the `!` chain line of `prefix_diff.py`, the Python script that compares captured Claude API requests for preserved thinking on models such as Claude Mythos 5.2 and Claude Haiku 5.5. The first trigger is already-sent turns returning with their `thinking` blocks changed in a way the API rejects, meaning a block removed from the middle or blocks reordered. The second is summarized messages that have not been removed.